A developer writing a meeting-notes summarizer on an Azure VM has finished the Claude Console setup and wants a Python client that signs in with the VM's managed identity.

The Anthropic Python SDK supports Workload Identity Federation, the exchange of an Entra token for an Anthropic access token, through `WorkloadIdentityCredentials`. It takes a function returning the Entra token string, plus the rule, organization, service account and workspace IDs:

```python
import os

import anthropic
import requests
from anthropic import WorkloadIdentityCredentials


def fetch_entra_token() -> str:
    response = requests.get(
        "http://169.254.169.254/metadata/identity/oauth2/token",
        headers={"Metadata": "true"},
        params={"api-version": "2018-02-01", "resource": "api://<APP_ID>"},
        timeout=5,
    )
    response.raise_for_status()
    return response.json()["access_token"]


client = anthropic.Anthropic(
    credentials=WorkloadIdentityCredentials(
        identity_token_provider=fetch_entra_token,
        federation_rule_id=os.environ["ANTHROPIC_FEDERATION_RULE_ID"],
        organization_id=os.environ["ANTHROPIC_ORGANIZATION_ID"],
        service_account_id=os.environ["ANTHROPIC_SERVICE_ACCOUNT_ID"],
        workspace_id=os.environ.get("ANTHROPIC_WORKSPACE_ID"),
    ),
)

message = client.messages.create(
    model="claude-opus-5-6",
    max_tokens=1024,
    messages=[{"role": "user", "content": "Hello from Azure"}],
)
```

`<APP_ID>` is the audience app registration's client ID. The token URL shown applies to VMs and VM Scale Sets. After construction, `client.messages.create(...)` is called in the ordinary way while the SDK handles exchange and refresh.